**`link_local_reach` finding**

`link_local_reach` is one of four findings that the NVIDIA OpenShell prover, the gateway's check on proposed policy changes, can raise. It means the proposal grants reach to a link-local IP range (`169.254.0.0/16`, `fe80::/10`) or to a known metadata hostname such as `metadata.google.internal`. Cloud metadata endpoints like `169.254.169.254` are in this space. The OpenShell v0.1.2 policy advisor guide says never to propose access to them, because they serve credentials regardless of what the sandbox itself holds.